Before approving a quarter of engineering time, Marcus, a CTO at an insurance software company, wants to know whether his team's plan for a network of cooperating AI assistants is worth it, or whether the one they already run could be improved. Anthropic's article of January 23, 2026, "Building multi-agent systems: When and how to use them," gives him grounds to test the simpler route first. It said that multi-agent systems, where several LLM instances work in separate contexts, were often applied where a single agent would perform better. Anthropic reported seeing teams invest months in elaborate multi-agent architectures only to discover that improved prompting on a single agent achieved equivalent results. The article added a condition: this calculus continues to evolve as models improve. Marcus can have the team improve the existing agent's prompts and compare results before committing.